Moving a slow code migration tool to the background, so that other tasks in the chat session are not blocked, calls for tool state to be polled natively at the data layer. Polling and fetching the result should also be deterministic, and the same approach should work for many tools at once instead of being hand-rolled for each. An Amazon team described this as its ideal for Model Context Protocol (MCP) servers. The Tasks proposal SEP-1686, dated 2025-10-20, said it directly supported that shared pattern.